"Can we just build one assistant instead of twelve separate pipelines?" an engineering manager at a property firm asks her team. Each department wants something slightly different from Claude, and nobody wants to maintain a dozen hand-built sequences.

An agent is the pattern she is describing: Claude gets a goal and a set of tools and figures out how to combine them, with no fixed sequence written in advance. Its appeal to developers is this flexibility. The team can build an agent once, make sure it works reasonably well, and then deploy it to handle a wide variety of tasks.

She should weigh the trade-off before committing. Claude Academy's course on Claude with Google Cloud's Vertex AI warns that agents come with significant drawbacks around reliability and cost. For any department whose task has exact, known steps, a structured workflow remains the better fit.